# Before and after: replacing a kickoff message with an outcome in Claude Managed Agents

A TypeScript script starts a Claude Managed Agents session whose only job is to write a pricing report. The original version sends a chat-style event, `user.message`, whose `content` is an array of content blocks:

```typescript
// Before
await client.beta.sessions.events.send(session.id, {
  events: [
    {
      type: "user.message",
      content: [{ type: "text", text: "Write a competitor-pricing report" }],
    },
  ],
});
```

A report is one deliverable that can be checked, the same category as a PR or another artifact. Such jobs start with `user.define_outcome`:

```typescript
// After
const rubric = `# Report rubric
- Output is a single \`report.md\` in /mnt/session/outputs/
- Every claim cites a source URL
`;

await client.beta.sessions.events.send(session.id, {
  events: [
    {
      type: "user.define_outcome",
      description: "Write a competitor-pricing report as report.md",
      rubric: { type: "text", content: rubric },
      max_iterations: 5,
    },
  ],
});
```

**What stayed the same.** The method is still `client.beta.sessions.events.send`, with the session ID as the first argument and an object containing `events` as the second. Both event types travel through it.

**What moved.** The request text left the `content` array and became `description`, a plain string naming the deliverable. The standard for a finished report now lives in `rubric`, an object with `type: "text"` and the criteria string in `content`.

**What was removed.** The `user.message` event is gone entirely. A kickoff uses one of the two events and never both, so the "after" block replaces the "before" block instead of joining it.

**What changes at run time.** The harness now grades each iteration against the rubric, and the agent revises until the work passes. `max_iterations` is optional: leaving it out gives 3, and the highest accepted value is 20.